**From a running tunnel pod to a server in use**

Putting a tunneled MCP server to work on Claude Platform means attaching it, either to the Messages API or to a Managed Agent. This comes after deployment. For a Kubernetes team, the order runs as follows: request access, because MCP tunnels are still in research preview; deploy the tunnel stack to the cluster; then attach the upstream MCP server, which is the server behind the tunnel. The deployment in the middle of that sequence is the job of the Anthropic Helm chart.